**Briefing: session state in a Zoom Video SDK iOS app**

This briefing summarizes what the iOS Video SDK skill in the partner-built Zoom plugin for Claude says about keeping a session and its interface consistent.

**What the skill covers.** Managing session state is one of the skill's stated purposes, and it names two mechanisms for it. One is tokenized join, where the app enters a session with a token. The other is event callbacks, through which the SDK tells the app what has happened. The skill also covers support for camera, mic, share and chat, with advanced media flows treated as optional.

**Where state comes from.** In the skill's implementation path, the app registers delegates when it initializes the Video SDK, before it joins. After joining with a user identity and a token, the app maps participant and media delegate events to UI state. Leaving or being disconnected calls for explicit cleanup.

**The risk and the recommendation.** The skill names UI desync as the problem to avoid, meaning an interface that has fallen out of step with the session. Its advice reads: "Prefer a deterministic session state machine to avoid UI desync." The wording is a preference for that design.

**The token behind the join.** The token used for joining is short-lived and is generated by the backend. The skill pairs this with a firm instruction: "Keep SDK key/secret on backend only." An iOS app built along these lines joins with the token, while the Video SDK key and secret remain with the backend service.